**`tags.claude_apps[<key>]` with other tags in `group_by[]`**

`tags.claude_apps[<key>]` groups by a tag with chat and session tags included in Claude Platform's Usage and Cost Analytics API (beta header `analytics-usage-cost-2026-08-24`). Adding any other tag, project tags included, brings in the limits for grouping with another dimension, so the longest range is 3 days. This request falls under that limit:

```
group_by[]=tags.claude_apps[cost_code]
group_by[]=tags.claude_project[cost_code]
```

Both kinds of tag count toward the limit of five tags. Neither counts toward the limit of five `group_by` dimensions.